Document generation with Skills, the beta Claude API feature that creates files through code execution, was timed in the Claude Cookbook tutorial of October 14, 2025, a Python notebook whose default model is `claude-sonnet-4-6`. Excel files with charts and formatting took about 2 minutes. Simple 2-slide PowerPoint presentations with charts took about 1-2 minutes. Simple PDF documents took about 40-60 seconds. These were observed times, and very complex documents may take longer.